**Q: I'm new to this. Since the freee plugin shows up in Claude's marketplace, I assume Anthropic has confirmed that its tools work properly?**

That assumption is mistaken. The freee plugin's listing in the Claude marketplace carries this warning: "Only use plugins from developers you trust. Anthropic does not control which tools developers make available and cannot verify that they will work as intended or that they won’t change." The warning has three parts. Developers, rather than Anthropic, decide which tools a plugin offers. Anthropic cannot verify that those tools will behave as intended. It also cannot verify that they will stay the same. For the freee plugin, which connects freee's products to Claude, the listing's advice is to use it only if you trust its developer.